**Q: Our CEO wants to read the agent's plan before we run anything. I've got the plan text in a variable, so what's a tidy way to keep it on disk?**

The Claude Cookbook chief of staff notebook (September 2025) has a Python helper for this, `save_plan_to_file`. It takes a plan extracted from a Claude Agent SDK plan-mode run (`permission_mode="plan"`) and writes it as a timestamped Markdown file named in the pattern `plan_%Y%m%d_%H%M%S.md`. The `output_dir` parameter defaults to `chief_of_staff_agent/plans`, and the directory is created with `mkdir(exist_ok=True)`. The helper returns the saved file's `Path`.

```python
plans_dir = Path(output_dir)
plans_dir.mkdir(exist_ok=True)
timestamp = datetime.now().strftime("%Y%m%d_%H%M%S")
plan_file = plans_dir / f"plan_{timestamp}.md"
```

The function is defined in the notebook itself, so copy it into your own code.